# Briefing: running the Slack bridge in a shared Anthropic workspace

The Slack × Claude Managed Agents quickstart (`managed-agents/slack` in Anthropic's claude-quickstarts repository) relies on an Anthropic webhook to learn when a session has gone idle. The scope of that webhook is the Anthropic workspace, with four consequences.

**It sees nothing outside its workspace.** A Console-registered endpoint gets events only for sessions in the workspace where it was registered. Using credentials from a different one gives no deliveries and no error, so the Webhooks page's workspace picker should agree with the API key's Workspace column or with the `ant auth login` workspace.

**It sees everything inside.** Each `session.status_idled` in the workspace hits the endpoint, whether the session came from the bridge, another agent, a script or a teammate. The handler's first move is therefore `sessions.retrieve(id)`, followed by a check for the `slack_channel` metadata key and a 204 if the key is missing. Doing `events.list()` or other work earlier lets unrelated sessions throw 404 deeper in the handler.

**Some sessions can't be read.** Those created under other API keys in the same workspace are unreadable by the bridge's key, so the handler catches 404 and 403 on the retrieve. Every unrelated session still costs one `retrieve()` call to discard, and for that reason the quickstart advises a dedicated workspace for production.

**The metadata key is a filter and proves nothing.** Anyone holding credentials for the workspace can start a session on the same agent with any `slack_channel` and `slack_thread_ts`, and a handler that trusted them would post that person's text with the bot token. Checking `session.agent.id` and `session.environment_id` is a useful first filter only, since agent IDs are not secrets.